**Q: Was there an earlier published 3.x Helm chart for Claude Enterprise MCP tunnels before 3.0.0? I also want the digest so I can record it.**

**A:** There wasn't. Release 3.0.0, which came out on December 15, 2026, was the first published release of Helm chart 3. The chart is named `tunnel`, and that release listed it as follows:

```text
Name:    tunnel
Version: 3.0.0
Digest:  sha256:0a37c8cdadc366611c92db24d0c13bb616484d036acf7454b1d275fe9d92aa17
```

Record that value against the chart only. The proxy image `tunnel-gateway` and the tunnel client image `tunnel-client` had their own digests in the same release. Chart 3.0.0 is also the minimum version that Anthropic supports, and Anthropic gives notice before it raises that minimum.